**Decision guide: does a PHP feature idea fit `bedrock-runtime`?**

A PHP storefront team can call Claude through Amazon Bedrock's `bedrock-runtime` endpoint with only a bearer token, which replaces AWS credentials. Anthropic's PHP SDK needs little setup:

```php
<?php

use Anthropic\Bedrock;

$client = Bedrock\Client::withApiKey('your-bearer-token', 'us-west-2');

$message = $client->messages->create(
    maxTokens: 1024,
    messages: [
        ['role' => 'user', 'content' => 'Write a product blurb for a kettle.']
    ],
    model: 'us.anthropic.claude-opus-4-6-v1',
);
echo $message->content[0]->text;
```

Because that model is numbered 4.6, the SDK must stay pinned to a version from before the `2026-10-21` API version default, or requests can return a 400 error. Whether an idea fits depends on what else it needs.

| The idea needs | Verdict on `bedrock-runtime` |
|---|---|
| Plain requests, thinking, citations or structured outputs | Supported, all through the Messages API. |
| Caching of a long catalog prompt | Supported with explicit cache breakpoints; automatic caching is not. |
| Tool use, including the Bash, Computer use, Memory and Text editor tools | Supported. |
| Product photos or spec sheets given as URL sources | Not supported. |
| Uploads referenced through the Files API | Not supported. |
| Code execution, web search, web fetch or advisor | Not supported, since these are server-side tools. |
| Agent Skills, the MCP connector or programmatic tool calling | Not supported. |
| Claude Managed Agents | Not supported. |

Consider two proposals. Extracting size and color from supplier text into a fixed shape relies on structured outputs, so it fits. A competitor price watcher built on web search and web fetch does not fit, because both tools are missing from this endpoint.